Omar, a release engineer, is asked whether GitHub Actions has already been set up as a token issuer for the company's Anthropic organization. He has the list in front of him as JSON and needs to know which fields identify an entry.

The Claude API's List Federation Issuers endpoint (`GET /v1/organizations/federation_issuers`) shows four identifying fields in its example response:

```json
{
  "id": "fdis_01SDCCSbTxrXDpWc1phhtcfK",
  "issuer_url": "https://token.actions.githubusercontent.com",
  "name": "github-actions",
  "type": "federation_issuer"
}
```

The example `id` starts with `fdis_`, and `type` is `"federation_issuer"`. Omar can scan `name` and `issuer_url` for values like these, keeping in mind that archived issuers appear only with `include_archived=true`. Fetching the list takes an OAuth access token with the `org:admin` scope, not an Admin API key.